**When PySide6 or another package won't install on a Mac in Claude Science**

An install of a package such as PySide6 can end in `Operation not permitted` when `pip` runs it on a Mac in Claude Science (beta). The setting is **Run directly on this Mac** or remote control, both of which sandbox the code and, to help protect the Mac, block some of the file names that Mac apps use. To get the package anyway, tell Claude to add it through its packages tool.